Claude Mythos 5.2 was released by Anthropic on November 9, 2026. Its lifecycle status is Active (verification required), which reflects that only organizations verified through Anthropic's verification programs may use it. Retirement of Claude Mythos 5.2 will come no sooner than November 9, 2027, one year after release. That date is a lower bound on retirement, not a scheduled shutdown day.